**`/api/auth/challenge` and where the code verifier is kept**

The `/api/auth/challenge` endpoint in the Zoom plugin's In-Client OAuth example, from Anthropic's `knowledge-work-plugins` repository, returns only two fields to the frontend: `codeChallenge` and `state`. The PKCE code verifier, the secret from which the challenge is hashed, is left out of the response. It is stored server-side only, in the session, together with the state.

```javascript
// Store in session (server-side only)
req.session.codeVerifier = verifier;
req.session.state = state;

res.json({ codeChallenge: challenge, state });
```